The summary flag `server_tools.supported`, found in each model's `capabilities` object in the Claude Models API, looks at just two tools: web search and code execution. Accepting one of them is enough to make it `true`, so the flag alone doesn't say which. Other server tools fall outside `server_tools` altogether. Web fetch is one such tool, and this flag says nothing about whether a model accepts it.